**Exercise: two lists of eleven**

*Background.* Resumable Messages, a beta on the Messages API, let Claude continue a long response in a later request by means of a resumption token. Two AWS options each list eleven models for the beta.

Amazon Bedrock (bedrock-runtime), through InvokeModel only (not Converse) and not in AWS GovCloud: Claude Fable 5.2, Claude Fable 5.1, Claude Fable 5, Claude Mythos 5.2, Claude Mythos 5.1, Claude Opus 5.5, Claude Opus 5, Claude Opus 4.8, Claude Sonnet 5.5, Claude Sonnet 5, Claude Haiku 5.5.

Claude Platform on AWS: Claude Fable 5.2, Claude Fable 5.1, Claude Fable 5, Claude Opus 5.6, Claude Opus 5.5, Claude Opus 5, Claude Opus 4.8, Claude Sonnet 5.6, Claude Sonnet 5.5, Claude Sonnet 5, Claude Haiku 5.5.

*Questions.*

1. How many models do the lists share?
2. Which models are unique to each list?
3. Does the third AWS option, Amazon Bedrock, offer an alternative for Claude Mythos 5.2, Claude Opus 5.6 or Claude Sonnet 5.6?

*Solution.*

1. They share nine: three Claude Fable versions, Claude Opus 5.5, 5 and 4.8, Claude Sonnet 5.5 and 5, and Claude Haiku 5.5.
2. The bedrock-runtime list alone has Claude Mythos 5.2 and Claude Mythos 5.1, since Claude Platform on AWS includes no Claude Mythos model. Claude Platform on AWS alone has Claude Opus 5.6 and Claude Sonnet 5.6.
3. It doesn't. Amazon Bedrock lists none of the three. Claude Mythos 5.2 therefore has one AWS route, bedrock-runtime, with its InvokeModel and AWS GovCloud limits. The two 5.6 models also have one AWS route, Claude Platform on AWS. Outside AWS, Microsoft Foundry (hosted on Azure) lists Claude Sonnet 5.6 for the beta and omits Claude Opus 5.6.